Real-time notifications for new shipments come from broadcasting an event on an event bus once the shipment has been created:

```typescript
this.eventBus.broadcast(shipment.id, {
  type: 'SHIPMENT_CREATED',
  timestamp: new Date().toISOString(),
  data: shipment
});
```

Before that point, the request has passed three middleware steps, `this.authenticate`, `this.validateRequest(ShipmentSchema)` and `this.rateLimit`, and the caller has received HTTP 201 with the new id, the status `'CREATED'` and `_links`. A try/catch wraps the work and passes failures to `this.handleError(error, res)`. This is the shipment creation route, `POST /api/v2/shipments`, in the sample TypeScript REST API from Anthropic's Code Modernization Playbook.